Building a small status widget for a parking-garage help assistant, a developer maps each Admin API state of the company's Amazon S3 bucket to a color. He can't find a state for red.

Customer-owned storage in Enterprise Frontier Safeguards (EFS, beta) has no `status.type` value for failure. The four values are `pending_configuration`, `available`, `active`, and `draining`. The Claude Console's **Failed last check** label, which means the most recent check didn't pass, comes from two fields read together: `status.type` is `available` or `active`, and `healthy` is `false`.

His widget should turn red on that combination. A `draining` bucket is outside it, because the Console keeps showing **Draining** after a failed check. Green also needs caution: when a daily check reaches no result, `healthy` keeps its earlier value, which may be `true` for a bucket that has stopped working.